In a journaling app written in Go, Claude's reflections arrive in fragments, and the whole reply has to be stored afterwards. The developer glues the fragments together with his own string concatenation and would like to drop that code.

The Anthropic Go SDK can assemble a streamed Messages API response itself through `message.Accumulate`, which folds each event into one message. He declares `message := anthropic.Message{}` before the loop, calls `message.Accumulate(stream.Current())` inside the `stream.Next()` loop, and checks the error that the call returns.

```go
// params is an anthropic.MessageNewParams
stream := client.Messages.NewStreaming(ctx, params)
defer stream.Close()
message := anthropic.Message{}
for stream.Next() {
    if err := message.Accumulate(stream.Current()); err != nil { log.Fatal(err) }
}
if err := stream.Err(); err != nil { log.Fatal(err) }
// message.Content now has the complete response
```

There are two error checks, one per event and one for the stream as a whole. After both pass, he saves `message.Content` to the journal entry.